Shopify Sales & CRO Skills - Automations.app, a plugin in the Claude marketplace, is made up of ten skills. According to its listing, they cover Shopify Markets, conversion rate optimization (CRO), product pages, cart and checkout funnels, coupon profitability, gamified and exit-intent popups, signup forms, and email marketing. The individual skills carry names such as shopify-cro-experiments and shopify-embedded-forms.